**Adding PDFs, images, and CSV files to a Claude artifact**

To bring PDFs, images, or CSV spreadsheets into a tool Claude built, have the artifact include a control for uploading files. The totals are capped at 1 GB and 5000 files per artifact. SVG images max out at 2 MB each, and other files at 20 MB. Uploading is open to the owner and to organization members who can edit the artifact. It falls under artifact storage (Pro, Max, Ultra, Team, and Enterprise; Claude Desktop and web). Storage in legacy artifacts, made in a chat before September 16, 2026, takes only text.